The only data hire at a growing startup wants coworkers to ask Claude their own business questions, but the list of possible practices looks far too long for one person. Anthropic's data team gives a short starting point in "How Anthropic enables self-service data analytics with Claude," published June 3, 2026. For a team starting from zero, it says three things will capture most of the upside: a handful of canonical datasets, a few dozen offline evals, and a thin knowledge skill. Offline evals are simple question and answer pairs that show whether there are critical gaps. The team says everything else it describes, which includes adversarial review and correction harvesting, was added once those three pieces were built. The startup's analyst can follow the same order.